The Image Generator plugin by MegaScenes, available in the Claude plugin marketplace, does not rely on a generative media model to make its output. Its listing states this directly: "Pattern tiles composed without a generative media model." The tiles are instead assembled from explicit shapes, repetitions, layout and palette, and they are saved in the user's MegaScenes library.